**How a Windows PC reaches a remote session host**

When someone on a Windows PC opens an SSH remote session in Claude Desktop, the connection to the host machine is made by one of two clients. It goes either through an OpenSSH client installed on the PC or through the SSH client that is built into Claude Desktop. An administrator who already knows the app's SSH client settings can rely on them here, since those settings cover Windows devices as well.